**Watching the log of Claude Code's background-session supervisor**

The supervisor that hosts Claude Code's background sessions writes its log to `~/.claude/daemon.log`. To watch new lines appear in that file live, use `claude daemon logs`, which keeps going until `Ctrl+C` stops it. A different route to the log is to have the supervisor run in your terminal's foreground, printing as it goes, and the command for that is:

```bash
claude daemon run
```